**One cause, different codes, depending on setup**

Whether a request set the Slack channel up changes how its refusal is labeled in the beta Claude Tag API for Claude Enterprise organizations.

| Refused over | No setup | Request also set the channel up |
| --- | --- | --- |
| Reply mode | `400`, no `error_code` | `slack_channel_set_up_settings_refused` |
| Restricted runner pool | `400`, `runner_pool_restricted` | `slack_channel_set_up_settings_refused` |

A restricted pool is a self-hosted runner pool limited to some members. Because both causes share a code after a setup, `slack_channel_set_up_settings_refused` alone doesn't distinguish them.